**Q: Where does Claude Code's self-hosted Agent Proxy get AWS credentials? I was going to reuse my own `aws login` profile.**

That won't work. The self-hosted Agent Proxy refuses a profile that uses IAM Identity Center, `aws login`, or `credential_process`, and you shouldn't give the proxy's account a person's sign-in or a person's access keys.

The proxy needs an AWS identity when its secrets file has `aws-secretsmanager:` material, which reads AWS Secrets Manager, or an `identity: aws_credentials` entry, which signs sessions' requests. It finds that identity as the AWS SDK does. Sources include:

* EKS Pod Identity
* An IAM role for its service account
* An ECS task role
* The EC2 instance profile
* `AWS_*` environment variables set for it